Claude supports both clinical trial protocols and regulatory affairs, according to Anthropic's life sciences page. For protocols, Anthropic says Claude researches FDA guidances, analyzes comparable trials on ClinicalTrials.gov, and generates structured protocol drafts ready for review with biostatisticians and regulatory affairs. For regulatory affairs, Anthropic says Claude compiles structured submissions from clinical and preclinical data with automatic cross-referencing against FDA guidance, and flags gaps in the regulatory package before anything ships.